# Decision Guide: Which Agent Workflow Fits the Task?

These questions apply the guidance in Anthropic's article "Common workflow patterns for AI agents—and when to use them". Its overall rule is to start with the simplest pattern that solves the problem.

**How much should the agent decide?** A fully autonomous agent picks its tools, the task order, and the stopping point. A workflow sets the overall flow, checkpoints, and boundaries, and leaves room for dynamic behavior, reasoning, and tool use in each step. Autonomy is shaped, not removed.

**Do the steps depend on each other?** Sequential workflows, which run tasks in a fixed order, are the default. They suit multi-stage processes built on prior outputs, data transformation pipelines where each stage adds specific value, tasks that inherent dependencies keep from being parallelized, and draft-review-polish cycles. Skip them if one agent can handle everything effectively, if agents must collaborate rather than hand off, or if the task doesn't naturally form steps.

**Is latency the bottleneck, with independent tasks?** Move to a parallel workflow, where agents run simultaneously. Anthropic also recommends it when several perspectives on one problem are needed. Its forms include sectioning (one agent processes queries while another screens for safety issues), evaluations with one quality dimension per agent, and voting, which aggregates assessments of the same content.

**Does anything rule parallel out?** Anthropic advises against it when:

- agents need cumulative context or must build on each other's work;
- resource constraints like API quotas make concurrent processing inefficient;
- no clear strategy exists for contradictory results;
- aggregation grows too complex or degrades output quality.

**Can a quality gain be measured?** Only then add an evaluator-optimizer loop, which refines an output iteratively.